The Manage -> Webhooks page in the Console handles two tasks for Claude Managed Agents webhooks, the signed POST notifications that Anthropic sends when a resource changes state. One task is registering an endpoint. The other is rotating that endpoint's signing secret, the `whsec_`-prefixed value used to verify deliveries. Both are done on this page because Claude Platform has no programmatic API for endpoint management yet.